The DocuSign browser flow of the job-post-builder skill, in Anthropic's Small Business plugin, opens with three steps. Claude navigates to `https://app.docusign.com`, where the user should already be logged in; if a login screen appears, Claude pauses, asks the user to log in, and then continues. Next it clicks **Start** and **Send an Envelope**, which some UI versions label **New** or **Use a Template**. Third, it clicks "Upload Documents" and uploads the `[Role]-Offer-Letter.docx` file created in Phase 5.